**Q: My Claude Code routine runs on a schedule, on GitHub events and from an API call. Do I have to rebuild it to drop one of those?**

No. Routines are now called cloud scheduled tasks (research preview), and the things that start one are its triggers. The task runs when any one of them matches, and you can add or remove triggers at any time in the **Trigger** row of the task's edit dialog.

When a task has two or more triggers, each shows a trash icon there. For a schedule or GitHub event trigger, click its trash icon and then **Save changes**. An API trigger works differently: you remove it by deleting its token instead.